**Nightly GitHub Actions job, hours of Claude API calls over WIF, GitHub JWT fetched once at startup. What has to change?**

The SDK needs a current JWT whenever it refreshes. With Workload Identity Federation (WIF), GitHub's identity token expires about 5 minutes after issuance, and the Anthropic SDK rereads `ANTHROPIC_IDENTITY_TOKEN_FILE` each time it renews the Anthropic access token. A job that runs longer than that access token's lifetime cannot rely on the startup copy.

New JWTs are always obtainable, because `ACTIONS_ID_TOKEN_REQUEST_URL` stays valid for the entire job. Pick one of three approaches:

- Rerun the step that fetches the JWT at intervals.
- Put that fetch in a background loop that keeps the file current.
- Pass the SDK a token provider that calls `ACTIONS_ID_TOKEN_REQUEST_URL` directly in place of the file path. This option is unavailable in Java.